**Test plan: unit tests for a TypeScript wrapper around Claude message batches**

The wrapper under test builds requests for the Message Batches API, which handles Messages API requests asynchronously, and interprets what comes back. Each case uses hand-written fixtures.

*Group 1: request builder.* Four settings are off limits for a request inside a batch. Give the builder a `params` object containing each in turn and assert that our own validation refuses it before submission: `stream`, `speed`, `fallbacks`, and `max_tokens: 0`.

*Group 2: result handler.* The handler branches on `result.result.type`, which has four values, and each gets a fixture.

| Fixture type | Expected behavior |
|---|---|
| `"succeeded"` | Reads `result.result.message.content` and outputs `block.text` only for blocks whose `type` is `"text"` |
| `"errored"` | Passes the error to the retry rule |
| `"canceled"` | Records the request as canceled |
| `"expired"` | Marks the request for resubmission |

*Group 3: retry rule.* The deciding value is nested at `result.result.error.error.type`. With `"invalid_request_error"`, the request did not pass validation, so assert that it is held for correction and not resent as is. With any different type, assert that it is classed as a server error and queued as safe to retry.

*Group 4: cancellation.* Stub the SDK call below and check how the wrapper reads its return value.

```typescript
const cancelled = await client.messages.batches.cancel(messageBatch.id);
console.log(cancelled.processing_status); // "canceling"
```

The fixture must spell the status `"canceling"`, with one l, so that a comparison against a double-l spelling fails the test. A final case confirms that canceled requests are picked up from the results, where their type is `"canceled"`.